**Client SDK and `ant` CLI versions for offering EFS**

The Claude client SDK and the `ant` CLI should be on their latest version when your organization offers Enterprise Frontier Safeguards (EFS) to its own customers on Claude Platform. Anthropic's samples for two tasks need the latest version: working with the EFS eligibility list and marking customers as eligible. Confirm the version of whichever tool you use before you try any other EFS troubleshooting fix.